**Q: So once I say "proceed anyway" for a contractor who has already started, the worker-classification skill just gives me its normal output and I can rely on it?**

No. When a user overrides the prospective-only gate, the worker-classification skill in Anthropic's claude-for-legal employment-legal plugin tells Claude to prepend a banner to every output of the skill for that session. The banner is headed:

```
⚠️ SCOPE MISMATCH — OUT-OF-SCOPE USE
```

It states that the output is for planning purposes only and is not a remediation plan. It also says the output does not scope existing back-pay, penalty or payroll-tax exposure and does not substitute for a reclassification-risk assessment. On reliance, the consequential-action gate then requires an attorney's yes before the analysis is treated as reliable.